Hana, a data analyst, told her team's Claude-based SQL helper, "don't use temporary tables." An hour later the app summarized the conversation to free up room, and the summary mentioned neither her instruction nor a join that had already failed.

The developer maintaining the helper can adopt the Errors & Corrections section from the Claude Cookbook's "Session memory compaction" recipe (Claude API, Python, `claude-sonnet-4-6`). It is one part of session memory, the structured summary that replaces old messages:

```
## Errors & Corrections
- Problems encountered and how they were resolved
- Approaches that failed (so they aren't retried)
- User corrections: "don't do X", "actually I meant Y", "that's wrong because..."
Capture corrections verbatim—these represent learned preferences.
```

The failed join gets recorded so that it isn't attempted again. Hana's sentence is to be copied word for word rather than paraphrased, because a correction is a learned preference.